**Are SSH sessions in Claude Desktop's Code tab still beta? And if I take a host off our list, does running work just carry on?**

They left beta. For third-party (3P) deployments, Claude Desktop v19.28495.1 (2026-12-15) made SSH sessions in Code generally available. The defaults didn't change: on installs that you manage, SSH sessions stay off until you list hosts in `sshHostAllowlist`.

Running work does not carry on. The same release changed removal so that taking a host out of `sshHostAllowlist` also ends the work running on that host, within minutes. Check for active sessions on a host before you edit the list.